An astronomy elective teacher wants to end the period knowing whether anyone's thinking moved, and she wants students to see it for themselves. In Anthropic's `k12-lesson-plan-creation` skill, a grades 9–12 science lesson closes with a Formative Check designed around that comparison.

At the start of the lesson, in the Launch Phenomenon phase, each student independently wrote an initial explanation of the phenomenon. In the Formative Check, students go back to that opening quick-write and assess it themselves with three questions: "What in your original explanation was correct? What was incomplete or wrong? What specific evidence revised your thinking?"

The third question asks for specific evidence, so her students point to what changed their explanation rather than only reporting that it changed. The skill gives this phase no stated number of minutes.